**What's Claude Mythos 5? I saw it named alongside Claude Fable 5 and wondered whether I can just sign up and call it.**

Not without verification. Claude Mythos 5 is a separate offering aimed at defensive cybersecurity workflows, and Anthropic makes it available only to organizations that have been verified through one of its verification programs. The Cyber Verification Program is one such program.

On paper the two models line up: Claude Mythos 5 has the same specifications and the same pricing as Claude Fable 5. That means figures such as the 1M-token context window, the 128K max output, and the $10 input / $50 output per million tokens carry over. What sets Claude Mythos 5 apart is its intended use and its restricted access.